**Q: I assumed the Revolut X plugin for Claude was only for looking things up, with nothing for testing a strategy. Is that so?**

No, the plugin also supports strategy testing. Backtesting trading strategies is one of the stated uses of the Revolut X plugin in the Claude marketplace, next to checking balances, viewing orders and analyzing markets. Two tools in its list carry the `grid_` prefix: `grid_backtest` and `grid_optimize`. The first is named for backtesting and the second for optimization. As with the rest of the plugin, which is made by Revolut LTD., you work with these tools by describing what you want in natural language in Claude.